**Picking an input mode for a conversational agent**

Four needs point to the same choice in the Claude Agent SDK. The application carries on a back-and-forth exchange with Claude, as a chat interface does. Its messages include images. It has to interrupt Claude in the middle of a response. Or it changes the model or permission mode during a running session. In each of these cases, the mode to pick is streaming input, which keeps the session open, and not a single-shot call with one prompt string.